Something in Nadia's Claude Code setup is misbehaving, and she suspects one of her own automations. Her usual routine is to cut those blocks out of her settings file, paste them into a scratch note, and paste them back later.

The `disableAllHooks` setting replaces that routine. It turns off hooks, any custom status line, and any custom file suggestion command temporarily, with nothing deleted from settings:

```json
{
  "disableAllHooks": true
}
```

The key is a Boolean, unset by default, so hooks run. It can go in any settings file: user (`~/.claude/settings.json`), project (`.claude/settings.json`), local (`.claude/settings.local.json`), or managed. If several files set it, the highest-precedence value applies.

One limit matters on a company laptop: only managed settings can disable managed hooks, so Nadia's change leaves the hooks her organization deploys running.